**McAfee in the Claude marketplace: three tools, correct? What are they called?**

Correct. The McAfee listing in the Claude marketplace on claude.com provides exactly three tools:

- `check_email_for_scam`
- `check_text_for_scam`
- `check_website_url`

The names point to what each one examines: an email, a text, or a website address. McAfee's listing describes the product as real-time scam detection brought directly into Claude, where users share suspicious emails, texts, social messages, or links and, according to the listing, receive instant analysis, an explanation of the risk, and guidance on next steps.